# Worked example: turning a rollout wish list into Claude apps gateway sections

A platform team is rolling out the Claude apps gateway and has collected requests from several groups. Each request maps to a section of `gateway.yaml`.

*"Only people from our identity provider should get in."* This is the job of `oidc`, a required section. It connects the gateway to the identity provider (IdP) over OpenID Connect, holds the issuer, client and claim mapping, and determines who can sign in.

*"Send inference to Microsoft Foundry."* The required `upstreams` section handles that. The alternatives there are Anthropic, Amazon Bedrock, Claude Platform on AWS, Claude Models on Google Cloud (Anthropic managed) and Google Cloud's Agent Platform.

The remaining requests land in optional sections:

| Request | Section |
| - | - |
| Show developers a notice at sign-in | `login_notice` |
| Offer an admin-curated model list with per-upstream IDs | `models` and `auto_include_builtin_models` |
| Give each IdP group its own managed settings policy | `managed` |
| Forward OTLP data to the observability stack | `telemetry` |
| Load test without calling a model provider | `load_test_mode` |
| Set Admin API auth and retention for spend limits | `admin` |
| Decide whether spend limits fail open or fail closed | `enforcement` |
| Apply contracted rates and a multiplier | `pricing` |
| Allow or deny by IP | `access_control` |
| Cap request size | `limits` |
| Bound upstream time-to-first-byte | `timeouts` |
| Limit sign-ins per IP | `rate_limits` |

The finance group asked a follow-up question about `pricing`. Its rates and multiplier feed the spend meter, and they also shape the cost figures that developers see.